A hotel lobby kiosk answers guests' weather questions. Its developer, new to the Claude API, has enabled schema-checked calls for a `get_weather` function on claude-opus-5-6 and is about to write a regular expression that pulls the city out of the reply.

No text parsing is needed. With strict tool use (`"strict": True` on the tool in Python), a call arrives as a structured content block whose `type` is `tool_use`. The block names the tool in `name` and holds the validated arguments in `input`. A question about San Francisco's weather produces:

```json
{
  "type": "tool_use",
  "name": "get_weather",
  "input": {
    "location": "San Francisco, CA"
  }
}
```

The kiosk reads the arguments from `response.content[x].input`, where `x` is the position of that block, and hands `location` to its weather service. The `input` is guaranteed to follow the tool's `input_schema` when the stop reason is `tool_use`.